Lena designs hardware gadgets and has only recently begun using AI assistants. Two Claude Academy courses have similar names, and she cannot tell which to take first. She would like a solid grasp of the basics instead of a quick summary.

The order for her is AI Fluency: Framework & Foundations first, then AI Fluency for Builders. The builder course builds on Framework & Foundations and adapts it to the builder context, where speed of implementation and the human role in judgment create their own considerations for AI collaboration. AI Fluency for Builders covers the foundational AI Fluency concepts only lightly. Participants who want a deeper understanding should complete Framework & Foundations before beginning the builder-focused curriculum. After that, Lena can move on to applying Delegation, Description, Discernment and Diligence, the four competencies of the 4D Framework, to her own products.